Credentials, file lists, and project names are what to sort out in your shell before running Docker Compose commands against self-hosted Claude Managed Agents. A leftover base URL, API key, or auth token is handed to the server and used for its model calls, so clear them with `unset ANTHROPIC_BASE_URL ANTHROPIC_API_KEY ANTHROPIC_AUTH_TOKEN`. The other two preparations are conditional. A stack with additional Compose files needs every file named in `COMPOSE_FILE`, and a stack with its own project name needs it exported as `COMPOSE_PROJECT_NAME`.